# Giving a Claude Managed Agents Agent Its Skills in Python

A skill is a reusable, filesystem-based resource that gives an agent domain expertise such as workflows, context and best practices. In Claude Managed Agents, you attach skills when you define the agent, through the `skills` array passed to `client.beta.agents.create()`. The array is part of the agent definition and is not set on the session. Agent creation uses the `managed-agents-2026-04-01` beta.

**Step 1: Decide which kind each skill is.** Anthropic supplies pre-built skills for common document tasks. Custom skills are those your organization created through the Skills API.

**Step 2: Write one entry per skill.** A pre-built skill takes `"type": "anthropic"`, and its `skill_id` is simply the skill's name: `"xlsx"`, `"docx"`, `"pptx"` or `"pdf"`, for example. A custom skill takes `"type": "custom"`, and its `skill_id` is the ID that the Skills API assigned, such as `"skill_abc123"`.

**Step 3: Create the agent with the Python SDK.**

```python
agent = client.beta.agents.create(
    name="Financial Agent",
    model="claude-opus-5-6",
    system="You are a financial analysis agent.",
    skills=[
        {"type": "anthropic", "skill_id": "xlsx"},
        {"type": "custom", "skill_id": "skill_abc123", "version": "latest"},
    ]
)
```

**Step 4: Choose versions.** The `xlsx` entry above has no `version`, while the custom entry spells out `"latest"`. Both end up on the latest version, because `version` defaults to `"latest"` when omitted. The field is optional for Anthropic skills and custom skills alike, and either kind also accepts a specific version number.